To tell reported figures from forecasts, years in the first-page financial summary table are labeled "A" for actual and "E" for estimate, across two to three years of history and two to three years of projections. That page also presents three or four investment points, each set off with a ■ character, headed by a bold topic line, developed in three to five sentences and led by key numbers. Both formats are page 1 rules from Task 5 (Report Assembly) of the initiating-coverage skill in anthropics/financial-services.